**Forms, custom connectors and reconnects skip Claude's sign-up offer**

After a failed connection, a Claude connector's button can read **Reconnect** or **Re-authorize**, and in that state Claude makes no sign-up offer. Adding your server as a custom connector has the same result. So does any form that your connector shows in Claude ahead of connecting, whether it asks for a region, a server URL, or some other required value. In each case the person doesn't see the **Continue with Claude** dialog box, which belongs to the beta feature called sign-up from your connector.